Fatima, a site reliability engineer, leaves Claude Code running in auto mode on a cleanup script and returns to find that a call was blocked. She wants to know which command it was, whether the block ends the matter, and where she can look at it herself.

Since Claude Code version 2.1.314, the message for a call blocked by auto mode answers all three questions. It names the command. It says that Claude may retry and that auto mode checks again, so Fatima knows a further attempt is possible and will be checked too. It also points to `/permissions` as the place to review the call. In that same release, the review tab of `/permissions` is called Recently blocked, which is where Fatima goes next.